**When the sample size-checking hook measures content**

Checking content size happens only under one condition in the plugin-dev toolkit's sample configuration-driven hook for Claude Code. The measurement itself takes two lines:

```bash
input=$(cat)
file_size=$(echo "$input" | jq -r '.tool_input.content | length')
```

Afterwards `file_size` is tested against the configured limit with `[ "$file_size" -gt "$max_file_size" ]`. None of this runs if an earlier guard fires:

```bash
# Skip if not in strict mode
if [ "$strict_mode" != "true" ]; then
  exit 0
fi
```

Any value other than `"true"` ends the script there. The hook-development reference's Pattern 10 example calls this condition strict mode and holds it in `strict_mode`.